**How Claude Code handles a code change request**

Claude Code, running in the terminal, turns a short request into an edit. Given the prompt below, it locates the appropriate file in the project and shows the user the change.

```text
add a hello world function to the main file
```

Claude Code may ask for approval before making the change. When that question appears, selecting **Yes** approves the edit. Which actions need approval depends on the session's permission mode, the setting for what Claude can do without asking first.